Doppel's deep-pivoting test ran Claude Opus and Claude Sonnet on the same stream of alerts from October 5 to 14, 2026. Pivoting means following details unique to a threat actor to find related sites and infrastructure. According to Anthropic's case study on Doppel, Claude Opus found about three times as many distinct domains as Claude Sonnet. Each Opus run cost about twice as much, so the cost per domain found was about 30% lower.